Images, videos, audio and documents are the four media types that a Claude Code user can upload for social media through one automation plugin. Engagement can be tracked with the same tool, either at platform level or for a single post. Both capabilities, media upload and two-level analytics tracking, are key features of Postiz, which Nevo David made and which is listed in the claude.com plugin marketplace.